# Design note: what read-only IAM access exposes on Claude Platform on AWS

Claude Platform on AWS names its AWS IAM actions in `VerbNoun` style, choosing verbs so that `Get*` plus `List*` gives a principal (an IAM identity) a clean read-only boundary. Read-only describes what the principal cannot change. It still allows reading full content, because several `Get` actions bundle metadata with the data itself.

**Files.** `GetFile` authorizes `GET /v1/files/{id}` and `GET /v1/files/{id}/content`. A read-only principal can fetch the bytes of a file. The other file actions are `ListFiles` (`GET /v1/files`), `CreateFile` (`POST /v1/files`) and `DeleteFile` (`DELETE /v1/files/{id}`).

**Skills.** `GetSkill` spans four routes:

```text
GET /v1/skills/{id}
GET /v1/skills/{id}/versions
GET /v1/skills/{id}/versions/{version}
GET /v1/skills/{id}/versions/{version}/content
```

The last one downloads skill content. Enumeration uses `ListSkills` (`GET /v1/skills`), while writes use `CreateSkill` (`POST /v1/skills`), `UpdateSkill` and `DeleteSkill` (`DELETE /v1/skills/{id}`).

**Batches.** With `GetBatchInference`, a principal reads a batch's metadata and also downloads its results.

**Sessions.** `GetSession` opens session metadata, events and the event stream, which is the conversation history. It also opens session resources and session threads, down to each thread's events and stream.

These grants arrive through managed policies too. `AnthropicReadOnlyAccess`, `AnthropicInferenceAccess` and `AnthropicLimitedAccess` each include `GetBatchInference` and `GetSession` by way of their `Get*` wildcards. `AnthropicSelfHostedEnvironmentAccess` names `GetSession` explicitly.

When a dashboard only needs to enumerate files or skills, `ListFiles` and `ListSkills` are the actions for those routes, and neither authorizes the `/content` routes.